**Worked example: which scheduled task runs will the Claude Compliance API list?**

An administrator at a Claude Enterprise organization wants to predict what the Compliance API's remote session list will return. That list covers sessions, meaning individual conversations with Claude, that run in the cloud. Four users describe their scheduled tasks.

**Ana** has a Cowork scheduled task that runs in the cloud, which she created in the unified Claude experience. Her runs are listed. Cloud runs of Cowork scheduled tasks are covered, and creating the task in the unified experience keeps it inside that coverage.

**Ben** added a repository in the scheduled task form. That is one way to create a Claude Code cloud scheduled task. The list leaves out most runs of Claude Code cloud scheduled tasks, so the administrator should not expect Ben's runs.

**Chloe** attached a GitHub event trigger to her task. A GitHub event trigger, like an API trigger or a repository, is an example of a form choice that produces a Claude Code cloud scheduled task. The prediction matches Ben's.

**Dev** also has a Claude Code cloud scheduled task, but one of its runs belongs to a project in the new projects experience. This is the exception to the omission, and the list can return that run.

The administrator had to gather these descriptions from the users, because no Compliance API endpoint lists or retrieves scheduled tasks. For Ana's runs and any other listed runs whose transcripts must be kept, the administrator sets up a regularly scheduled export, since a user can delete a task, and its sessions with it, at any moment.